**Setting up a JWT library for Claude ID tokens**

A JWT library verifies the signature on a Sign in with Claude (beta) ID token once it has two inputs. For keys, point it at Anthropic's public keys, whose location is the `jwks_uri` in the discovery document. For the algorithm, allow only the one that your app uses. ES256 is that algorithm unless you switched the app to RS256. Copying every algorithm from the discovery document into the allowed list is a mistake to avoid.